A 5-year projection period and a terminal growth rate of 2.5-3.0% are the defaults a user gets without specifying either value. Both can be changed, and the user may also provide Bear/Base/Bull growth and margin assumptions as scenario cases. Specific weighted average cost of capital (WACC) inputs can be given when the capital asset pricing model (CAPM) is not being used. These are the optional parameters of dcf-model, the discounted cash flow valuation skill in Anthropic's anthropics/financial-services repository.